`ShoppingAgent` and `MerchantAgent` are the agent classes that a Python project scaffolded by `/scaffold-commerce-agent` (commerce-builder plugin, `anthropics/commerce-agents`) constructs. Each is built with these keyword arguments:

```
backend=
skills_dir=  (or skills=)
config=
client=
memory_store=
```

The memory store comes from `commerce-common/commerce_common/memory.py`. The project supplies its own backend, a `StorefrontBackend` or `MerchantBackend` subclass, and its own `ShoppingAgentConfig` or `MerchantAgentConfig`. It also holds a copy of the role's `skills/`, its own `evals/` and `tests/`, and a shell. The prompt, tools, gates and executor are imported from the packages.